Prompts that combine directions, background, examples and changing input leave room for misreading. Separating the kinds of content lowers that risk for current Claude models, among them Claude Haiku 4.5 and the Claude 4.6 and later models. A developer might place directions in `<instructions>`, background in `<context>` and the variable material in `<input>`, so that Claude can parse the whole prompt without ambiguity. The name for this technique is structuring prompts with XML tags.